**Q: I run the platform team's reverse proxy, which pulls the credential from `X-Api-Key` and forwards traffic to the Claude API. Should I do anything before app teams pick up newer SDK or `ant` releases?**

Teach the proxy to read the `Authorization` header first. SDK releases and releases of the `ant` command-line tool that send API version `2026-10-21` by default transmit the API key as `Authorization: Bearer`. A proxy or gateway that inspects only `X-Api-Key` finds nothing there, and the calls end in 401 errors even though the key is fine.

Microsoft Foundry clients are the exception: they don't send the key as `Authorization: Bearer`. If some teams use Foundry clients and others don't, you could see one group unaffected while the other fails, which points at the header rather than the keys.